A developer running an email-drafting assistant for real estate agents gets a large Claude API bill and plans to swap in a cheaper model that afternoon. The project has no eval, meaning no set of test cases that scores output quality.

Model selection should be the last cost lever she touches. The model sets the intelligence ceiling, and with no eval a swap is the riskiest change available. Free wins come first: prompt caching, input-token hygiene, loop hygiene, output-token hygiene and batch processing cut spend while leaving quality alone. Effort and budgets follow, and the model comes after them.

A project that has an eval and is hillclimbing against it (one change at a time, keep or revert) can explore model and effort together early. The eval can reveal that a stronger model at lower effort is the cheaper combination, a case that stays invisible otherwise.